`ClientOptions.Credentials` is one of three forms that a client's credential can take in v13 of the C# `Anthropic` SDK, the release that uses Claude API version `2026-10-21`. The others are `ApiKey`, for an API key, and `AuthToken`, for an authentication token. A client holds just one of them, and setting a second throws an `ArgumentException`, with `null` not counting.

```csharp
AnthropicClient client = new() { AuthToken = token };
```